Each morning a ski resort publishes a snow report, and the webmaster wants Claude to write it from the patrol's measurements. He has his API key in hand. The other services he has connected each wanted their credential in a different place, one in the URL and another in the body, so he is unsure where this one goes.

For raw HTTP calls to the Claude API, authentication happens through the `x-api-key` header, and its value is the developer's API key. He exports the key as an environment variable and lets the shell fill in the header:

```bash
export ANTHROPIC_API_KEY="your-api-key"

curl https://api.anthropic.com/v1/messages \
  -H "Content-Type: application/json" \
  -H "x-api-key: $ANTHROPIC_API_KEY" \
  -H "anthropic-version: 2026-10-21" \
  -d '{
    "model": "claude-opus-5-6",
    "max_tokens": 16000,
    "messages": [{"role": "user", "content": "Write a snow report: 18 cm new, base 140 cm, 22 lifts open"}]
  }'
```

If the key is scoped to the whole organization, the request also needs `anthropic-workspace-id` with a `wrkspc_...` workspace ID, except on Admin API requests, which refuse that header.